To find out how much a member has spent so far this month, which spend limit is in effect for that member, and where the limit comes from, an admin of a Claude Enterprise organization can query all three values per member. The interface that returns them is the Claude Enterprise Admin API, through its spend limits features.